Fatima is setting up a role for sales engineers on her company's Claude Enterprise plan. They need to build demos from chat and from Claude Code, pass them to teammates, and run some as installed apps. She searches the role editor for an apps switch and finds none.

The Artifacts capability in a custom role is the one to turn on. It grants creating artifacts from chat on the web and in Claude Desktop, creating and publishing artifacts from Claude Code and Cowork, and sharing chat and Cowork artifacts within the organization.

There is no separate capability for artifacts installed as apps (beta). Users in custom roles without the Artifacts capability can't use these apps. The organization-level switches still come first: Artifacts and Install as app must be on in Organization settings > Artifacts, and Install as app is off by default on Enterprise plans.